**Q: I wanted Claude to look up gift prices, but I can't find the web search switch anywhere. Did I lose the feature? I thought you always had to flip it on first.**

You probably haven't lost anything. If you have the new Claude experience, there is no web search toggle. Claude searches the web on its own when a search would help with your request.

Just ask for what you need. A request like "find specific loose leaf tea samplers under $25 with good reviews that I can pick up nearby" is the kind of task where web search lets Claude find products and check local store availability. Outside the new experience, Web Search is something you enable.